**Conditional access and fallback defaults in Claude Code status line scripts**

Conditional access and fallback defaults are the two techniques a Claude Code status line script uses for incomplete input. Conditional access covers fields left out of the stdin JSON entirely, such as `vim`, `pr` or `rate_limits`. Fallback defaults cover fields that are present but `null`, such as `context_window.used_percentage` early in a session or `context_window.current_usage`.

```bash
input=$(cat)
mode=$(echo "$input" | jq -r '.vim.mode // empty')
used=$(echo "$input" | jq -r '.context_window.used_percentage // 0')
```